A floor manager at a bank's phone support centre asks Owen, the in-house developer, for two buttons: one that changes the state shown for one person in Zoom, and one that changes it for a whole group heading into training. The Zoom Contact Center API treats this as updating user status and offers a call for each case. Both use PATCH, and the presence of a user ID in the path tells them apart.

```
PATCH /contact_center/users/{userId}/status
PATCH /contact_center/users/status
```

The first request updates one user's status. The second is the batch version for several users, with the operation ID `Batchupdateuserstatus`. Owen takes both paths from the endpoint inventory in the Zoom plugin of Anthropic's knowledge-work-plugins repository and prefixes them with `https://api.zoom.us/v2`. The inventory advises checking the API Hub operation page for exact scopes before implementation.